"At a glance" opens a social studies lesson plan from Anthropic's `k12-lesson-plan-creation` skill. It gives the grade band, time, plainly named materials, and the lesson's C3 inquiry focus in plain words, such as "C3: evaluating sources and using evidence". It also has a one-line lesson arc naming phases with their minutes, and the standard verbatim in a `special` callout. That callout is the one verbatim quote of the standard; everywhere else standards go by code plus a short gist.